# Code review: a config.toml for the Claude Science desktop app

The file below was written for the Claude Science desktop app, the standalone app whose access ended on December 16, 2026 (January 8, 2027 for Enterprise). Claude Science is now in Claude. The author wanted no telemetry, a managed data folder, no background update check, and a code-execution sandbox without network access.

```toml
[update]
auto_update = false
disable_telemetry = true
data_dir = "/Users/ana/ScienceData"

[sandbox]
network_isolated = true
```

**`disable_telemetry` has no effect here.** It sits under `[update]`, and Claude Science silently ignores this key below a line in square brackets. At the top of the file, it stops product-usage telemetry and error reports. Setting the `DO_NOT_TRACK` environment variable (for example to 1) where the app reads it at launch is the other way to do this.

**`data_dir` is ignored for the same reason.** Fix it with care. Moving the line up doesn't move work already on the computer, so members can stop seeing that work in Claude Science.

**`network_isolated` is the wrong key.** Sandbox network access is blocked by `enabled = false` under `[sandbox.network]`.

**`auto_update = false` is placed correctly, with limits.** It turns off only the background check, and a member can still check for and install an update from inside Claude Science. On a Mac where Claude Science opens in its own window, the key requires version 0.1.69 or later.

The corrected file:

```toml
disable_telemetry = true
data_dir = "/Users/ana/ScienceData"

[update]
auto_update = false

[sandbox.network]
enabled = false
```